A developer-experience lead has launched an internal agent, but few colleagues have tried it, and his announcement went mostly unread. He wants to know how such a tool spreads inside a company.

Ramp Staff Software Engineer Austin Ray described what happened with Inspect, Ramp's internal background agent, in Anthropic's Office Hours interview with Boris Cherny. Inspect is accessed via the web, and a lot of people kick off work from Slack. In the middle of a conversation, someone mentions @Inspect and asks it to handle the matter, put up a PR (pull request) to fix it, or investigate it. Ray said this ended up being the main way adoption spread. A person would hop into someone else's thread and ask @Inspect to help, and the colleague would see it and say, "oh, you can just do that? Great."